**Carrying on after the context is summarized**

Appending a single user turn and touching nothing else was enough for a follow-up request to succeed on Claude Fable 5.2 and Claude Opus 5.5, even with `prefix_mismatch_behavior` at `"error"`. Anthropic checked this on the Claude API on November 9, 2026, using adaptive thinking. The follow-up included the model's previous reply as received, whose thinking block came after a compaction block. That reply existed because roughly 55,700 tokens had exceeded the 50,000-token trigger set for compaction at a token threshold.